Thinking blocks, meaning the `thinking` and `redacted_thinking` content blocks in a Claude API assistant turn, have to be passed back exactly as received when an application uses tools. The rule covers every such block, including one whose `thinking` field is empty. A mismatch with what the API originally returned can produce a 400 `invalid_request_error`. Review any step that selects blocks by type before resending, since it must keep both `thinking` and `redacted_thinking`.